**People on my team keep mentioning "skills" in Claude Cowork. What is a skill, exactly?**

In Claude Cowork, a skill is a reusable playbook. Concretely, it is a folder of files and resources that teaches Claude how to do one specific kind of work the way you want it done. When you start a task that matches the skill, Claude loads that playbook and follows it. Suppose your team drafts board memos in a particular way: a board memo drafting skill captures that approach, so Claude works from your process when the task comes up and you don't have to explain it from scratch again.